**What's the beta header for the Claude Tag API, and who qualifies?**

*Planning automation around read-only mode. Thought this was generally available.*

It is a beta. Claude Tag read-only mode, the organization setting that stops most manual Claude Tag changes in claude.ai and Slack, is covered under the beta Claude Tag API. The beta header is:

```
experimental-claude-tag-2026-10-21
```

Access to the Claude Tag API is limited to Claude Enterprise organizations. For your automation plan, keep in mind that no endpoint reads or changes read-only mode itself; an organization owner turns it on and off in claude.ai.